**Q: I'm new to Anthropic's commerce-agents repo. How do I run the shopping agent from my own Python code on the Messages API?**

The Messages API path is the reference loop in Claude Commerce Agents, and the example verticals are host applications built around it. Import `ShoppingAgentConfig` from `shopping_agent` and `ShoppingAgent` from `shopping_agent_runtime`, construct the agent with your backend, the skills directory and a config, then iterate over `stream_turn`:

```python
from pathlib import Path

from shopping_agent import ShoppingAgentConfig
from shopping_agent_runtime import ShoppingAgent

agent = ShoppingAgent(backend=your_backend, skills_dir=Path("shopping-agent/skills"),
                      config=ShoppingAgentConfig(brand_name="Your Store"))
async for event in agent.stream_turn(messages, session, state):
    ...
```

Here `your_backend` is your implementation of `StorefrontBackend` over your catalog, cart, order and policy systems. The example hosts take the session id in an `X-Session-Id` header.